**Parser expects reasoning before every tool call**

*Our logger reads Claude's thinking, then the tool call. It breaks only on requests where `tool_choice` requires a tool. Adaptive thinking is enabled, so why?*

Forcing the call removes the thinking. When `tool_choice` makes Claude call a tool, the response begins with that call and contains no thinking, even though adaptive thinking is on. Your logger should treat the thinking block as optional in any case: adaptive thinking means Claude decides anew on each request, and in a tool loop it can think before the first call, after any result, or not at all.

Check model support as well, because some models reject forced tool use. Confirm that each model you target accepts it before relying on a forced call.